Finding Claude Mythos 5.2 or Claude Fable 5.1 among the models that support schema-constrained output is not enough to rely on it, because the organization type also counts. Versions 5, 5.1 and 5.2 of both families support it, except in a CMEK organization. There, requests to Fable or Mythos models go out without `output_config.format` and without `strict`, and application code checks what comes back. The exception covers both parts of Claude API structured outputs: JSON outputs and strict tool use.